**I figured the `anthropic-version` and `anthropic-beta` headers only matter on Anthropic's own API. Do I drop them when I create a Managed Agents session through AWS or Google Cloud?**

Anthropic's examples keep them. The Create Session requests for Claude Platform on AWS and for Google Cloud (Anthropic managed) both send these three headers, with identical values:

```bash
-H 'Content-Type: application/json' \
-H 'anthropic-version: 2026-10-21' \
-H 'anthropic-beta: managed-agents-2026-04-01'
```

They match what the example for `https://api.anthropic.com/v1/sessions` sends, including the Claude Managed Agents beta value `managed-agents-2026-04-01`. The two dates differ, so copy each one exactly. What varies by platform is the URL and the authentication: SigV4 signing on Claude Platform on AWS, and a Google Cloud access token on Google Cloud (Anthropic managed).